**Division by zero in calls per connector**

*My script divides `connectors_used_count` by `distinct_connectors_used_count` on Claude Enterprise Analytics API user-activity records. It crashes on early December 2026 rows: positive numerator, zero denominator. How is that possible?*

That combination is a known limitation. For dates before December 14, 2026, `distinct_connectors_used_count` leaves out most connector use in Cowork cloud sessions, which run in Anthropic-managed environments instead of on the user's machine. One user can therefore show connector calls and zero distinct connectors on the same day. It affects the field in `cowork_metrics` and in `chat_cowork_unified_metrics.sessions`.

Guard the division, and don't wait for a correction, because those dates are not restated. If you run cloud sessions, the distinct count can climb on December 14 while use stays flat, so totals before and after that day shouldn't be compared.